An ML researcher doubts that an AI tool could make a substantial change inside a huge library written in several languages without someone steering it every few minutes. A test at Rakuten, described in Anthropic's customer case study, speaks to that doubt. Kenta Naruse, a Machine Learning Engineer at Rakuten, asked Claude Code to implement a specific activation vector extraction method in vLLM, an open-source library with 12.5 million lines of code in multiple programming languages. Claude Code completed the whole job in a single run lasting seven hours of autonomous work. Naruse's part was small but not zero. "I didn't write any code during those seven hours," he recalled. "I just provided occasional guidance."